**Three outcomes for a browser block in Python: ran, raised or skipped**

Each call from Claude's `browser_toolset_20260801` either returns content, throws, or is skipped after an earlier failure. One boolean tracks the last case, and the append sits outside the branches so no call goes unanswered.

```python
NOT_EXECUTED = "Not executed: an earlier action in this turn failed."


def handle_browser_action(name, tool_input):
    if name == "type":
        return f"typed: {tool_input['text']}"
    raise ValueError(f"Unknown or unimplemented member: {name}")


tool_results = []
failed = False
for block in response.content:
    if block.type != "tool_use" or block.toolset_name != "browser":
        continue
    result = {"type": "tool_result", "tool_use_id": block.id, "toolset_name": "browser"}
    if failed:
        result["content"] = NOT_EXECUTED
        result["is_error"] = True
    else:
        try:
            result["content"] = handle_browser_action(block.name, block.input)
        except Exception as err:
            result["content"] = f"Error: {err}"
            result["is_error"] = True
            failed = True
    tool_results.append(result)
```

Wrapped in a function that returns the list, this becomes `process_tool_calls(response: Message) -> list[ToolResultBlockParam]`.